**A frozen workbook and how far to trust the event number**

Excel stopped responding on a financial analyst's Windows laptop during a Claude for M365 task, and the firm's desktop engineer must write up the incident with a citation for each claim. In Event Viewer, under Windows Logs and then Application, she finds event 1002 from `EXCEL.EXE` at the minute the analyst reported.

The troubleshooting guidance for Claude for M365 reads event 1002 as a hang, meaning the app stopped responding, as opposed to event 1000, which is a crash. Her write-up needs one caveat: Microsoft has no official page that names event 1002. The meaning rests on a community answer on Microsoft Q&A titled "Excel freeze: Application Hang error". She can also confirm that the problem happened by running `perfmon /rel`, which opens Reliability Monitor and its daily timeline of crashes and hangs.